Selecting a site for carbon storage requires analyzing geological databases that are fragmented across state and county systems. Claude can be put to work pulling that scattered data together to identify candidate locations, and Anthropic's case study reports a dramatic cut in the time spent evaluating new sites and preparing permitting documentation at a company that does so. That company is the carbon removal firm Charm Industrial.